Game studios license a dialogue-generation tool that runs on Amazon Bedrock (bedrock-runtime). One studio asks that the tool's vendor, rather than Anthropic, look over whatever safety monitoring finds. The vendor's lead developer starts reading the Claude Platform setup steps and cannot match them to his Bedrock deployment.

He has the right feature but the wrong steps. Enterprise Frontier Safeguards (EFS) suits customers who want the vendor's team or their own to review monitoring results, with safety data in a bucket that one of them holds. On Amazon Bedrock (bedrock-runtime), EFS for customer traffic is in beta on the Messages API for three models only: Claude Fable 5.2, Claude Fable 5.1 and Claude Fable 5. Applying and setting up go through the steps written specifically for Amazon Bedrock. If the tool currently calls any other model, the studio's EFS traffic needs to move to one of those three.